**An agent design that needs GitHub access, vaults and budgets**

An architect sketches a Claude agent that relies on GitHub access, vaults, permission policies and session budgets, and asks whether a Google Cloud project can host the plan. All four are available, each in beta. Agent configurations, outcomes, event deltas and async tools have the same beta status. These features come with Claude Managed Agents on Claude Models on Google Cloud (Anthropic managed), which also provides sessions; apart from sessions, the Managed Agents features listed for this offering all carry the beta label.